**Claude for M365 repeated sign-in prompts**

The Claude for M365 add-in keeps a user's Claude account sign-in in storage on the device. If it asks for that sign-in every time the user opens the add-in or the browser, the browser or device is probably failing to keep that storage. There are five causes to check: blocked third-party storage, Safari, private browsing, clearing site data on exit, and profile cleanup on desktop.